A platform engineer's release agent uses the TypeScript Agent SDK in `bypassPermissions` mode. Locally, his in-process MCP tool `publish_release`, marked `permission_policy: "always_ask"`, always reaches the `canUseTool` approval callback. After moving to a cloud session, the tool runs unprompted, and adding `destructiveHint: true` changes nothing.

The difference is the `CLAUDE_CODE_REMOTE` environment variable. When it is `true`, as it is in a cloud session, `bypassPermissions` mode approves a call to an `always_ask` tool without the callback, whatever the tool's annotations. Anywhere else, the call reaches the callback.

To have the call reach his callback in the cloud session too, he runs that session in `default` or `acceptEdits` mode instead of `bypassPermissions`. The policy list that holds `always_ask` requires Agent SDK v0.3.301 or later and Claude Code v2.1.301 or later.